Ahead of the first request to Claude Managed Agents on Amazon Bedrock (beta), the AWS side has to be ready: the account, the IAM roles, and the sandbox that hosts the agent's built-in tools. A project that skips the SDK also needs a REST API reference. A single AWS resource covers both needs, giving the integration details for the setup and linking to that reference. It is AWS's guide to Claude Managed Agents, at https://docs.aws.amazon.com/bedrock/latest/userguide/claude-managed-agents-bedrock.html.